A final `stop_reason` of `refusal` after a client-side retry loop means the request went unanswered. When each Claude model in the list declines, the last refusal stands as the loop's result, and the app is the one that tells the user, with a message of its own. A Python check placed after the loop handles the case:

```python
if response.stop_reason == "refusal":
    print("Sorry, this request couldn't be answered.")
```

The wording of that message is up to your application.